The bill for a greeting-card writer dropped sharply last week, yet shoppers wait about as long as before for a verse. Its developer had stopped paying to process the same short instructions from scratch on each Claude API call and expected the speed to follow.

Nothing is necessarily broken. Prompt caching saves cost and saves time, and the two are separate results. On a short prompt the cost saving can be large while the gain in seconds is too small to see. As a latency lever, caching fits a long prompt that is read again on every call. In that case caching comes first, with static content at the top, and trimming or deferring input tokens the task doesn't use comes second. For the card writer, a timing difference inside the noise is reported as "can't tell", and the wait has to be found elsewhere.